Access limited to exactly the data and actions that the user authorizes is what one nonprofit donation plugin in the Claude marketplace says it provides. The mechanism it names is OAuth, which it calls secure. This is the claim made in the listing for Chariot, the plugin that lets nonprofits manage their gift processing directly from Claude.